**`ArgumentError` from the Ruby tool runner in v1.74.0**

An `ArgumentError` raised when creating a tool runner in v1.74.0 of Anthropic's Ruby SDK could be traced to a client-side compaction setting such as this one:

```ruby
runner = client.beta.messages.tool_runner(
  # ...
  compaction_control: {enabled: true, context_token_threshold: 100_000}
)
```

That release was where the keyword ceased to function. Upgrading further does not bring it back: the Ruby SDK for Claude API version `2026-10-21` has no `compaction_control:` option at all. Delete the keyword and configure server-side compaction, which summarizes the conversation within the API.